In Anthropic's On-Call Kit, the on-call health metric (weekly incidents and pages, split by business-hours and off-hours, plus false pages) is written as a required section of every weekly handoff. The handoff skill lives in `skills/handoff/`; a skill is a markdown instruction file that tells Claude how to do one job. Since the handoff must contain that section anyway, measuring on-call health costs nothing extra. The raw data comes from the paging audit trail set out in rule 3a of the kit's CLAUDE.md.